**I've got a destination in metadata-only mode, and Terraform still shows a number for its content byte limit. I figured the limit gets wiped in that mode, so is the provider showing me stale data?**

The limit isn't wiped, so seeing a number is expected. In the Anthropic Terraform provider's `anthropic_telemetry_destination` data source, a telemetry destination whose `traces.content_mode` is `metadata_only` keeps its `traces.max_content_bytes` value. That value applies once `content_mode` is `content`.

The field `max_content_bytes` is the most bytes of content, meaning model prompts and responses, and tool inputs and outputs, that one exported span can contain. Read the number on a `metadata_only` destination as the size that the API will shorten longer content to after the mode becomes `content`.